Resolve, the Claude-based AI assistant from IFS Nexus Black, relies on Claude's multimodal capabilities, meaning its ability to work with images as well as other kinds of input. With them, Resolve analyzes thousands of equipment images, correlates sensor readings, and connects patterns across visual inspections and operational data. The aim of this analysis is to catch problems in industrial equipment before they become failures.